To run the C++/CLI destructor of a wrapper object from C#, calling code has two options in the Zoom plugin's Windows Video SDK guide. One is to write a `try`/`finally` and call `Dispose()` by hand in the `finally` block, as shown below. The other leaves the `Dispose()` call to the language, which makes it automatically, and it is the one the guide marks as preferred: the `using` statement.

```csharp
var wrapper = new ManagedWrapper();
try {
    wrapper.Initialize();
    // use wrapper...
} finally {
    wrapper.Dispose();  // Calls ~ManagedWrapper()
}
```